How should a crossword-clue generator tell "our request was wrong" from "Anthropic is having trouble"? Its developer started listing status numbers by hand and wondered whether each server-side code needed its own handler.

One class per Anthropic SDK covers Claude API responses with status 500 or higher. Python, TypeScript and Ruby call it `InternalServerError`, Java and PHP call it `InternalServerException`, and C# calls it `Anthropic5xxException`. That range includes 500 (`api_error`, an Anthropic service issue) and 529 (`overloaded_error`, the API being temporarily overloaded), and both are retryable.

```python
try:
    msg = client.messages.create(...)
except anthropic.InternalServerError as e:   # status >= 500
    ...  # queue the puzzle for another attempt
```

The SDK already retries 5xx responses automatically, and `max_retries` customizes that behavior.